**Q: How do I pick an option in a Claude Code permission prompt with a screen reader? Arrow keys?**

No arrow keys are needed. In Claude Code's opt-in screen reader mode, menus that you'd normally navigate with arrows, permission prompts included, become numbered lists. Each option is announced as a numbered line, followed by a `Select with numbers` prompt that names the valid range. Type the number you want and press Enter. If the number isn't on the list, Claude Code announces the valid range and lets you try again. Escape cancels a menu whose prompt ends with `or Escape to cancel`. The `/effort` selector, a slider outside screen reader mode, turns into the same kind of numbered list.